**Q: A friend told me to flip on Web Search so Claude can look up current company info for my job hunt, but I can't find the switch anywhere. Is something broken?**

Probably not. It depends on which Claude experience you have. In the new Claude experience there is no web search toggle, and Claude searches the web when it helps, so you have nothing to turn on.

Your friend's advice applies outside the new experience. There, Web Search has to be enabled for Claude to search the web for current information, so check that it's on before asking about things like target companies or recent industry events.